**Is `is_error` only for exceptions thrown by my tool, or does it cover bad arguments from Claude too?**

Both. In Claude Messages API tool use, a `tool_result` is the block your code sends back in a `user` message to answer a `tool_use` block. Setting `"is_error": true` on it reports a failure, and it fits two situations:

* **Execution error:** your client tool ran and threw an error. Return the error message.
* **Invalid call:** your code inspected the call and found it invalid, for example because a required parameter is missing. Return text that states the error, and Claude can try the call again with corrections.

The flag is the same either way, and the `content` explains which failure occurred.